Lucía is renaming a component across forty files with Claude Code in manual mode. She checked the first ten diffs carefully, all were correct, and she is now approving the rest without reading them.

Accept Edits mode suits this stage. It auto-approves file edits for the remainder of the session, and it is meant for the moment when a user trusts the direction of the work and no longer wants to confirm every diff. Lucía toggles it with Shift+Tab, which cycles through Claude Code's permission modes.

The automatic approval covers file edits only. Other actions still prompt: if Claude wants to run a shell command, such as the test suite after the rename, Claude Code stops and asks Lucía first.